**Our Anthropic organization has HIPAA readiness switched on. Can we still set up organization-level webhooks?**

No. Organization webhook endpoints in the Claude API are not available to organizations with HIPAA readiness enabled. These are the endpoints created with `POST /v1/organizations/webhooks`, which belong to the organization rather than to a workspace and receive events such as `external_key.failed` or `user_profile.program_status_updated` at an HTTPS URL.

The feature is in beta. For organizations without HIPAA readiness enabled, two conditions still apply: each request must send `anthropic-beta: webhooks-2026-10-07`, and Anthropic must have turned the feature on for that organization. When either of those two is missing, the API answers with `404`.